Origin is a plugin listed in the Claude marketplace on claude.com. Its tagline reads "See what AI agents are doing across your endpoint fleet," where the fleet is the set of endpoints that an organization runs. According to the listing, a user can look at this agent activity without leaving Claude.